**Estimating cost when one Claude turn spans several requests**

A cost estimate that assumes one request per turn does not fit an application that resumes unfinished turns, where the first request may be followed by others that continue it. A failed resuming request adds to this: after a 429 error, a 5xx error or a stream `error` event it is sent again with the same token, and any retry that the API serves is billed. How a turn's requests are charged is set by the pricing rules of Resumable Messages, which is in beta (`resumption-2026-10-08`).